Dana, a backend engineer, asks Claude in a team channel to pull down a private GitLab project and push a fix branch. Minutes earlier Claude listed that project's open issues without trouble, yet the clone fails. She suspects a bad token.

The token is fine. Claude Tag's GitLab connector is API-only: its personal access token authenticates GitLab API requests, not git. Over HTTPS, cloning a private project fails and pushing to any project fails, even with the connector in place.

Through the API, Claude can still read repository contents, manage issues, review and comment on merge requests, and check pipeline status, as far as the token's scope and the account's role allow. When Dana needs a repository cloned into Claude's session workspace, that repository has to be connected through GitHub instead.